After two departments at a software vendor merged, one access group is left with no purpose. The DevOps engineer tidying up wants his Go cleanup job to remove it by ID.

In the Anthropic Go SDK, the beta method `client.Beta.Organization.RBACGroups.Delete` deletes an RBAC (role-based access control) group. It accepts a context and the group's ID as a string, takes no params struct, and sends DELETE /v1/organizations/rbac_groups/{rbac_group_id}.

```go
// client: the SDK client; ctx: a context.Context
// rbacGroupID: string
deleted, err := client.Beta.Organization.RBACGroups.Delete(ctx, rbacGroupID)
if err != nil {
	return err
}
```

The method returns `(*anthropic.BetaDeletedRBACGroup, error)`. That is a separate type from the `*anthropic.BetaRBACGroup` returned by `New`, `Get` and `Update` on the same service. `Delete` targets the whole group, while taking one person out of a group is the job of `RBACGroups.Members.Remove`.